Picture a person who signs in to an app with Claude on a laptop on Monday and on a phone on Friday, both times with `offline_access`. If the app then revokes Monday's token, the sign-in connection between the person and the app survives, since that token comes from before the latest such sign-in. In this Beta Service, ending the connection requires a revocation request whose `token` is the newest refresh token or the access token that came with it.